**An Admin API key cannot modify a federation issuer**

A script that authenticates to the Claude API with an Admin API key will not be able to edit a federation issuer, meaning an external OIDC identity provider that the organization trusts. The credential needed is an OAuth access token whose scope is `org:admin`. Running `ant auth login --scope org:admin` produces one, and a workload identity federation rule is the other route to it. This credential requirement belongs to Update Federation Issuer, the beta endpoint at `POST /v1/organizations/federation_issuers/{federation_issuer_id}`.